**Q: I talk like a human, so my first drafts are full of "a bunch of", "tons of" and "huge". What does Anthropic's pitch-agent plugin suggest for a banking deck instead?**

Each of those has an entry in the IB Terminology Reference, the list of investment banking (IB) wording kept in the pitch-agent plugin's ib-check-deck skill in the GitHub repository anthropics/financial-services. "A bunch of" becomes "multiple" or "numerous". "Tons of" becomes "substantial", and "huge" becomes "significant". For "tons of" and "huge", the reference offers a second route, which is to quantify: state the actual figure in place of the casual word.